# Two ways to count thinking: live estimates and billed usage

A streaming request to the Claude API can report Claude's reasoning in two numbers, and they serve different purposes. One is an approximate running figure for a progress display. The other is the count that you are billed for.

The approximate figure is a beta feature called the estimated token count. A request opts in with the `thinking-token-count-2026-05-13` beta header, after which `thinking_delta` events (the stream events that carry a thinking block's text) gain a field named `estimated_tokens`. An event can hold an estimate while holding no text at all:

```sse
event: content_block_delta
data: {"type":"content_block_delta","index":0,"delta":{"type":"thinking_delta","thinking":"","estimated_tokens":150}}
```

The `150` in that event is an increment. It says that roughly 150 reasoning tokens were produced since the previous estimate, and it is not a cumulative total. A display that wants a total sums the values. If a stream delivers `150`, then `null`, then `220`, the total is about 370, because `null` marks an event with no estimate and contributes nothing. The spacing between estimates is uneven, so a counter that sits still for a while is not evidence that the response has stalled.

The billed figure lives in `usage`. Since each estimate is approximate, their sum is approximate too, and cost reports, invoices and spending dashboards should take their numbers from `usage`.

Availability of the estimates varies. Claude Opus 5.6 and Claude Sonnet 5.6 send them with any `display` value, and other models send them with any value except `"summarized"`.